**Questions and answers: what fills Claude's context window**

*What is the context window?*
It is the maximum size of a language model's context. Context matters because it is one of only two places Claude's knowledge comes from, the other being what training baked into the model.

*How large is it?*
At the time the Claude Academy tutorial on context was written, the figure for flagship Claude models was up to a million tokens, which is about three copies of Moby-Dick.

*Few people write three novels in a chat. Who else adds to the window?*
The user is not its only author. Prepended context is placed there before Claude sees the user's first token. What it contains varies by product, and it can influence Claude's replies. Claude adds to the window too when it looks things up on its own before answering.

*Does a setting affect how much Claude adds?*
Yes, in part. The effort setting, which can be chosen in Cowork, Chat and Claude Code, influences how readily Claude reaches for more context. With effort set higher, Claude tends more toward searching, reading and checking first, which usually yields a better answer along with a bigger context window. With effort set lower, a direct answer is more likely.

*Is each message sent to Claude on its own?*
No. The whole window is re-sent on every turn of the conversation, which is why the choice of when to start a new session deserves some thought.

*Which sources can a single reply draw on?*
A reply can use knowledge from training, anything the user put into the conversation, and anything the model looked up.